**The `getDiagnostics` tool in JetBrains IDEs**

`getDiagnostics` is the tool that Claude calls to read a JetBrains IDE's inspection diagnostics when Claude Code is connected through the JetBrains plugin. Inspection diagnostics are the problems that the IDE reports, such as lint errors and syntax errors. The feature is named diagnostic sharing. It depends on Claude making the tool call: Claude Code doesn't ask the plugin for diagnostics on its own after edits.